A Claude Enterprise Analytics API cost or usage report filtered to only `chat` and `cowork` misses usage from Chat and Cowork unified, the experience that adds Cowork's features to claude.ai chat. Most of that activity is filed under its own product value. To include it, repeat the `products[]` parameter and add `chat_cowork_unified`:

```
products[]=chat&products[]=cowork&products[]=chat_cowork_unified
```